**Q: Our firm has access to a pile of BlackRock models, and this household isn't assigned to any. If I run the portfolio review in Claude for Financial Advisors, will it dump the whole list on me, or just pick one?**

Neither. BlackRock Advisor Center returns the firm's entitled models in bulk, but the `portfolio-rebalance-review` skill tells Claude not to recite them. Claude offers a short shortlist that brackets the household's actual asset-class split and names what each model is for. You make the pick: Claude never selects a model or risk profile and never falls back to stock risk-based sleeves. Until you choose, the mapping is left out and the rest of the review carries on. BlackRock-sourced model or fund suggestions are presented as options Advisor Center is offering, not as Claude's own recommendation.